**A colleague told me Checkmarx scans a few billion lines of code a year. Is that about the right scale?**

That figure is too low. Checkmarx's Claude Marketplace listing puts the volume at trillions of lines of code scanned each year, not billions. The number is the listing's own claim, given as part of its description of Checkmarx as an application security platform that security and development teams use to find, prioritize, and fix vulnerabilities before code ships. The listing states the scale only as "trillions of lines of code each year."